**Trying to keep infrastructure minimal on Claude Platform. What has to be true before one bucket can serve both EFS storage settings?**

The condition depends on the bucket type. An Enterprise Frontier Safeguards (EFS, in beta) workspace on Claude Platform can select the bucket under **Sealed Safety Data storage** for **Safety Case and Transcript storage** as well. On Amazon S3, the bucket has to be one that can receive Transcripts and Safety Cases. On Google Cloud Storage, the Data retention page has to show that setting. In either case you can make the selection when you first save or later. Once shared, the bucket also holds Transcripts, which are readable prompts and responses, so plan who can read it.